**Reaching a remote MCP server without building a client**

A developer who wants Claude to use a remote Model Context Protocol (MCP) server has the option of building an MCP client, but the Claude API offers a route that skips that step. The connection can be made from the Messages API itself, leaving no separate client to write. The feature that does this is the MCP connector, which sits among the server tools alongside web search and code execution.